**Is there a way to get at our Campfire ERP data from inside Claude?**

Yes. The Claude marketplace has a listing called Campfire, at claude.com/marketplace/plugins/campfire, and its tagline reads "Search, analyze, and export Campfire data". The listing describes an integration that lets users search, analyze, and retrieve data from their Campfire ERP (enterprise resource planning system) directly in Claude. In practice, the work of finding and examining those records happens inside Claude. The marketplace page carries an "Add to Claude" button for adding the integration.